**Individual items in a Claude Approvals people list**

A people list in `.claude/approvals.yml` names accounts for Claude Approvals, and it accepts these specific items. `ana-acme` is one login, single-quoted in a condition. `acme/payments` is a team of the repository's GitHub organization. `bot:dependabot` is one bot, with no `[bot]` suffix, and `bot:claude` means Claude's apps. `pr/authors` and `pr/opened_by` stand for the accounts that those facts hold. An item with `!` takes accounts away. It must be quoted, with single quotes in a condition, and placed beside an item with no `!`.

```yaml
seats: [{ count: 1, from: [humans, "!pr/authors"] }]
```